`tool_use_input_max_bytes` caps the `input` of each `tool_use` block in a remote (cloud) session transcript from the Compliance API for Claude Enterprise, at 10,000 bytes by default. An input cut off by the cap is no longer valid JSON, and its block carries `"truncated": true`. Parse inputs only from untruncated blocks. For the others, raise the cap and fetch the transcript again:

```bash
curl --fail-with-body -sS -G \
  "https://api.anthropic.com/v1/compliance/apps/sessions/remote/cse_01WpQrStUvXyZaBcDeFgHjK6/messages" \
  -H "x-api-key: $ANTHROPIC_COMPLIANCE_ACCESS_KEY" \
  -H "anthropic-version: 2026-10-21" \
  --data-urlencode "tool_use_input_max_bytes=-1"
```